To find the prerequisite and forward standards for a Social Studies lesson, Anthropic's `k12-lesson-differentiation` skill points Claude to what it knows of the state's vertical alignment, meaning how that state's standards line up across grades, for instance the standards of neighboring grades within the same strand. The Learning Commons Knowledge Graph does have a progression tool, and the skill uses it for Mathematics. For social studies standards that tool yields no data, so Claude is instructed to leave `find_standards_progression_from_standard` uncalled for the subject.